Snow-clearing routes change all winter, and a town contractor wants its dispatch agent to add new streets, fix old entries and drop closed roads on its own, with a record of every change. A memory store in Claude Managed Agents (public beta) fits: it holds text files that persist across sessions and is mounted at `/mnt/memory/<store-name>/`.

With `access: "read_write"`, the default on the session's `memory_store` resource, the agent can create, edit and delete files under that mount. Its writes persist to the store and produce memory versions (`memver_...`), immutable snapshots, just as a host-side `memories.update` call from the contractor's backend would. On self-hosted sandboxes, other sessions see those writes only after a sync.

The agent must never save credentials, API keys or tokens there, because memories return verbatim in later sessions.